A copied Claude Code session can end up working in the same checkout as you. With worktree isolation off and your session outside any linked worktree, the copy changes the very files you have open. A copy also stays put when the session began in a worktree of a bare-repository layout, which lacks a main working tree to go back to. In both situations the `/fork` confirmation finishes with `edits this checkout`. The copy is a background session listed in agent view (research preview).